**Thousands of people share our API key through our app. If something gets flagged, how would I work out who sent it?**

Two practices help with Safety Cases in Enterprise Frontier Safeguards (beta), where each case lists the IDs of the messages it covers.

First, Anthropic recommends logging the `id` of each Messages API response, which looks like `msg_...`, next to your own user ID. You can then match a case's message ID to a person.

Second, you can set `metadata.user_id` to an opaque ID, and that value comes back in the Transcript.

Starting the logging early often makes sense. Your logs cover only requests from the point you begin, so they can't trace a message sent before then.